**Halt rule: the reasoning behind it**

The halt rule of the Claude API's browser use tool (`browser_toolset_20260801`) tells your executor, the code that operates the browser, to run nothing further in a turn once a call has failed. Its justification lies in how a multi-call turn is written. A model such as `claude-opus-5-6` issues all the calls at once, planning the later ones on the premise that the earlier ones succeed. After a failure that premise no longer holds, so the remaining calls are answered as errors instead of being executed.